`cma-sandbox` is built from the directory `kubernetes/sandbox`, while `cma-server-image` and `cma-dispatcher` each name a Dockerfile with `-f` and use `.` as the context. These are the three images of self-hosted Claude Managed Agents on Kubernetes, and you build them yourself from the top directory of the extracted release archive. Set `REGISTRY`, `TAG` (the release's version), and `PLATFORM` (the nodes' architecture) first.

```bash
docker buildx build --platform "$PLATFORM" -f kubernetes/server/Dockerfile -t "$REGISTRY/cma-server-image:$TAG" --push .
docker buildx build --platform "$PLATFORM" -f kubernetes/dispatcher/Dockerfile -t "$REGISTRY/cma-dispatcher:$TAG" --push .
docker buildx build --platform "$PLATFORM" -t "$REGISTRY/cma-sandbox:$TAG" --push kubernetes/sandbox
```